**No mandatory delivery mode in MCP Events**

"No mandatory delivery mode" is a design decision in SEP-3415 (created 2026-10-05, Final), the Events extension for the Model Context Protocol (MCP). A server is not required to offer poll, push or webhook in particular, and it advertises its modes per event type. Mandating one would place an unacceptable burden on implementers: poll needs a history or a buffer, push needs a held connection, and webhook needs outbound HTTP plus hardening against SSRF (server-side request forgery). The extension itself is already opt-in.